The text editor tool splits the work differently from an ordinary custom tool in the Claude API. A custom tool requires two things from the developer: a JSON schema that describes the tool to Claude, and a function implementation that does the work. With the text editor tool, Claude already knows the full schema, so the developer writes only the implementation. A small schema stub identifying the tool still has to be included in requests.